Dreaming, offered in Claude Managed Agents under the feature name Dreams, is a review step for agent memory. Claude reads a memory store (the place where an agent saves information as it works) next to transcripts of the agent's past sessions. It then produces a new store that is cleaned up and reorganized, and that includes insights drawn from those transcripts. The feature is in research preview on the Claude API, so access has to be requested.